**Side by side: the two routes to an approved EFS user profile**

An application on Claude Platform that qualifies for a single Enterprise Frontier Safeguards (EFS) user profile (No to the end-user question, key and bucket held by the platform) needs that profile approved. When it has no approved profile, one observation picks the route: whether the Claude Console asked about end users. The Console might ask when you create the workspace with EFS on, or when you turn on EFS for the workspace, and it might not ask at all.

| | The Console asked | The Console didn't ask, or EFS was turned on with the Admin API |
|---|---|---|
| Your action | Answer **No** with EFS selected | Create an `application` user profile |
| How the profile comes about | The Console creates or selects it | You create it |
| Approval step | Wait for Anthropic's approval | Request EFS approval for the profile |

In the first column's route, the profile's ID is on the Console's **User profiles** page; copy it from there. The second route covers two situations that are handled identically, so an administrator who enabled EFS through the Admin API follows the same steps as one who used the Console and saw no question.

The routes share a contact. Whether you're requesting approval or checking on it, ask your Anthropic account team. Organizations without one contact the Anthropic sales team at https://claude.com/contact-sales.